**Q: I use Claude Tag at work. If I message it directly instead of in a channel, can it see my calendar and email, or only what I type?**

In a direct message (DM) with Claude Tag, Claude reads your own calendar, email and documents. That access makes two recurring jobs practical: briefing you before each meeting and drafting a recap of your week on Friday. You set up either one by telling Claude once in the DM when to post and what to include.

The DM is readable only by you. DMs need your own Claude account in the organization, and an Owner can switch them off for everyone, so check with your admin if Claude doesn't reply.